**I've written a policy check for shell commands. What does the config look like so a command can't run if the check itself breaks?**

Register your callback under `PreToolUse`, the Claude Agent SDK event that fires before a tool call, with a `Bash` matcher and the block option. Here `check_policy` and `checkPolicy` are your own callbacks.

Python (Agent SDK v0.2.177 or later):

```python
options = ClaudeAgentOptions(
    hooks={
        "PreToolUse": [
            HookMatcher(matcher="Bash", hooks=[check_policy], on_failure="block")
        ]
    }
)
```

TypeScript (Agent SDK v0.3.317 or later):

```typescript
import type { Options } from "@anthropic-ai/claude-agent-sdk";

const options: Options = {
  hooks: {
    PreToolUse: [{ matcher: "Bash", hooks: [checkPolicy], onFailure: "block" }]
  }
};
```

The spelling differs by language: `on_failure` in Python and `onFailure` in TypeScript. With either, a failing check blocks the Bash call.